The web search tool and the web fetch tool on Claude Platform work as a pair when a request enables both. Web search finds pages, and web fetch retrieves the full content of a webpage or PDF at a given URL. If the user names a specific page or document but supplies no link, Claude searches to locate it and then fetches the result. A message such as "read the README from the anthropics/anthropic-sdk-python repository" is handled this way: the search step produces the address, and the fetch step brings in the content.